Claude Fable 5 remains available with the status Active (legacy), and its retirement will come no sooner than June 9, 2027. An application that calls several Claude models needs the same two pieces of information, lifecycle status and retirement commitment, for each one it depends on. Both are listed for every Claude model on the "Model deprecations" page of the Claude Platform documentation, located at platform.claude.com/docs/en/about-claude/model-deprecations.